The owner of a two-person software shop answers support mail herself. Today's pile holds a misaligned icon, a wish for dark mode and a question already answered in her help pages. She wants a defensible way to put these behind weightier problems without ignoring them.

All three match P4 (Low), the lowest level in the priority framework of the ticket-triage skill from Anthropic's customer-support plugin. P4 is for minor inconveniences: cosmetic or UI issues that don't affect functionality, feature requests and enhancement ideas, general questions or how-to inquiries, and issues with simple, documented solutions.

Low priority still carries a deadline. The skill's SLA expectation, meaning its response-time target, is a response within 2 business days, with resolution at normal pace.